**Q: My old Claude Code config notes mention `feedbackDrafts`. Should I still set it when I configure a new machine?**

No, leave it out. The `feedbackDrafts` setting was removed from Claude Code on December 7, 2026, together with the Claude-drafted feedback feature. The key's scope was user or managed, meaning it went in `~/.claude/settings.json` or in the managed settings an organization deploys, so those are the places where an older entry would be.

Don't confuse it with `feedbackSurveyRate`, a different Claude Code setting with a similar name that changes how often the session quality survey appears.